An internal auditor at a hospital network sees a line reading "payments" on an account movement schedule and wants to pull the same ledger entries herself. Without knowing how the number was retrieved, she cannot repeat the check.

The roll-forward skill of the month-end-closer plugin in Anthropic's anthropics/financial-services repository addresses this. It tells Claude to tie each activity line of the schedule, such as additions, accruals, reversals or payments, to a query against the general ledger (GL). The query has three parts: the account, the date range and a journal-source filter. Claude is to run it through the internal-gl MCP, the connector that the skill names for GL queries, and to cite the query. On a schedule built this way, the payments line carries the account, dates and journal-source filter behind its amount, which gives the auditor what she needs to retrace it.